A developer who maintains a trial-forecasting pipeline wants one place to change how its reports read, because the summary, the long write-up and the later edits all come from different prompts. In the clinical-trial-forecast skill, part of Anthropic's anthropics/life-sciences GitHub repository, that place is `prompts/STYLE_GUIDE.md`. The skill has Claude estimate the probability that a registered clinical trial meets its goal and write a cited report. The style guide is loaded into every report-writing prompt: the narrative, the appendix, the summary, condensing, copy-editing and the claim-ledger edits. It comes before the task instructions and overrides anything else in the prompt, so a conflicting instruction in one task prompt loses to it. Its opening direction is to write "like a careful human analyst explaining the case to a colleague, not like a machine emitting compressed facts."